To create billing objects in Airwallex from Claude, there is a separately named tool for each object type. A product uses `create_billing_product`, a price `create_billing_price`, a meter `create_billing_meter` and a coupon `create_billing_coupon`. Customers, subscriptions and invoices correspond to `create_billing_customer`, `create_billing_subscription` and `create_billing_invoice`. All seven are in the tool list of the Airwallex plugin in the Claude marketplace.